When a Claude API workload needs to finish sooner, one lever shortened Anthropic's published runs and reduced their cost per task as well. Scores dipped slightly, so the gain is not free, and a developer should test it on their own tasks and model before keeping it. The lever has two parts: state to Claude that time matters, and show it a clock of elapsed time. It fits cases where wall-clock duration is a real concern for the application.